If a tool can authenticate only with an API key and has to call `POST /v1/organizations/invites`, the default block on sensitive Claude Admin API actions stops it. Lifting that block is an admin's job and happens in the Claude Console. The admin should first weigh the risk that a leaked key would let its finder perform sensitive actions too. To proceed, open the Security page at https://platform.claude.com/settings/security and turn on the toggle named **Allow API keys to perform sensitive actions**.